Retention and conflicts purposes are the reasons a finished matter stays readable in the regulatory-legal plugin of Anthropic's claude-for-legal repository. Nothing is deleted when a matter ends. Its folder is relocated to `matters/_archived/<slug>/`, where the slug is the short name of the matter, and the date of closing is written to the matter's `history.md` log. The command that performs this archiving is `/regulatory-legal:matter-workspace close <slug>`, part of the `matter-workspace` skill.